# Bug report: command errors never reach our error log

**Setup.** A Python Agent SDK application reads the output of Claude Code's built-in `Bash` tool from `UserMessage.tool_use_result` and tries to log whatever commands write to standard error.

```python
def log_errors(result):
    if result["stderr"]:
        print("Command error:", result["stderr"])
```

**Symptom.** A compiler prints errors, yet the function doesn't show them.

**Cause.** The key names don't correspond to the process's two streams. `stdout` holds everything the command wrote, with standard output and standard error interleaved in one stream. `stderr` holds only notices added by the tool itself.

**Fix.** Treat `stdout` as the command's full output, and check the status keys before printing it:

```python
def log_bash(result):
    if result["interrupted"]:
        print("Command was interrupted")
    if result.get("backgroundTaskId"):
        print("Running in background:", result["backgroundTaskId"])
    if not result.get("isImage"):
        print(result["stdout"])
    if result["stderr"]:
        print("Tool notice:", result["stderr"])
```

`interrupted` is a boolean reporting whether the command was interrupted. `isImage` is optional and signals that `stdout` contains image data, which is why the new function skips printing in that case. `backgroundTaskId`, also optional, identifies the background task when the command is running in the background.

**Follow-up.** The log would be easier to scan with details from the tool's input. `command` is the only required key there. Claude may also supply `description`, a clear summary of 5-10 words, `timeout`, a number of milliseconds, and `run_in_background`, which sends the command to the background when true. Because those three are optional, a log line should fall back to `command` whenever `description` is missing.